Some custom tools finish without returning any text. A C# client of Claude Managed Agents (beta) covers that case by checking the string with `string.IsNullOrEmpty` and using "(no output)" as a stand-in. The real or substituted string is then wrapped in a `BetaManagedAgentsTextBlock` and assigned to the `Content` property of the custom tool result event, `BetaManagedAgentsUserCustomToolResultEventParams`. `RunCustomTool` below is the tool runner that you write.

```csharp
string text = RunCustomTool(call.Name, call.Input);
if (string.IsNullOrEmpty(text)) text = "(no output)";
BetaManagedAgentsEventParams reply = new BetaManagedAgentsUserCustomToolResultEventParams
{
    CustomToolUseID = call.ID,
    Content = [new BetaManagedAgentsTextBlock { Text = text }],
    IsError = false,
};
```